An engineering manager emails setup instructions for the company's internal ticketing server to every new hire, and half of them never follow through. She wants everyone to have it in Claude Code without losing the servers they picked themselves. The `managedMcpServers` setting does this: it provides remote MCP servers to every user alongside their own.

It works only from a managed settings source: server-managed settings, a gateway policy, `managed-settings.json`, an MDM profile, or the HKLM registry. Placed anywhere else, it has no effect.

Users can't delete these servers. Running `claude mcp remove` on one returns:

```text
MCP server "<name>" is provided by your organization (managed settings) and cannot be removed locally.
```

A `managed-mcp.json` file would suit her less, since servers that users configure in Claude Code don't load under it.